Yuki's team has a hundred questions about their HR handbook, each with an approved answer. After every change to their search pipeline, an intern reads Claude's replies beside the approved ones and ticks a spreadsheet, which takes most of a day.

The end-to-end evaluation in the Claude Cookbook guide "Retrieval augmented generation" (July 2, 2024) gives that job to a judge model. In the recorded run the judge was Claude 3.5 Sonnet. It compared a Generated Answer, the pipeline's output, with a Correct Answer, the reference, and replied in this form:

```xml
<content>
<explanation>The Generated Answer is correct. ...</explanation>
<is_correct>true</is_correct>
</content>
```

The `<is_correct>` value is `true` or `false`, and `<explanation>` gives the reasoning. Yuki can count the verdicts to get an accuracy figure and have the intern read only the explanations attached to `false` results.